When a Zoom REST API call fails and the developer needs to interpret an HTTP status code, a Zoom error code or the format of the error response, the guide to read is Common Errors. Trouble with rate limits, token refresh, pagination pitfalls or other gotchas belongs to a second guide, Common Issues. Both live in the `troubleshooting/` folder and are the two troubleshooting guides of the `build-zoom-rest-api-app` skill in the partner-built Zoom plugin (anthropics/knowledge-work-plugins).